**Keeping tool results out of your checkpoints in TypeScript**

A message of type `"user"` with a UUID isn't always something you can rewind files to. In the TypeScript Claude Agent SDK, a checkpoint is a prompt you sent that starts a turn, whereas a user message holding a tool result is not one. After enabling `enableFileCheckpointing: true` and the `replay-user-messages` extra argument, narrow the stream to real checkpoints by also requiring that the message has a truthy `isReplay` property.

```typescript
for await (const message of response) {
  if (message.type === "user" && "isReplay" in message && message.isReplay && message.uuid) {
    safeCheckpoint = message.uuid;
  }
}
```